Claude Cowork's big untapped opportunity is structured workflows, in the view of Jamf software engineer Nick Benyo. He told Anthropic that he had worked with teams that have full React web apps dedicated to provisioning resources and spinning up pipelines, usually with an entire team building and maintaining them. Benyo called these a natural fit for Cowork and a stronger case than Jamf's self-evaluation skill. His reason was that the React workflows are rigid and break when something goes wrong or a step doesn't apply, while Cowork is adaptive by default.